# Troubleshooting outbound connections from a self-hosted Agent Proxy

These entries apply to Claude Code's self-hosted Agent Proxy, the HTTPS proxy that runners and their sessions connect through.

**Session requests fail although `HTTPS_PROXY` names the corporate egress proxy.** Forwarded traffic never uses that variable. The Agent Proxy connects directly and disregards `HTTPS_PROXY` and `NO_PROXY` when forwarding, and Anthropic API calls from runners and sessions are part of that traffic. OAuth 2.0 token requests go direct as well, and so do token requests made with a Google Cloud service account key from a secret reference. Give the machine a direct route to the Anthropic API and to the hosts that sessions call.

**Some traffic does appear at the egress proxy.** This is expected. The Agent Proxy's own HTTPS calls to the Anthropic API, to AWS, and to Google Cloud for its cloud identity and Secret Manager respect both variables. GitHub traffic that it relays does too.

**The proxy can't obtain a credential.** A cloud identity, a secret manager, OAuth 2.0 client credentials, and JWT bearer credentials each depend on outside services. Check outbound access to the ones in use, which include AWS STS and Secrets Manager, Google Cloud's token hosts, `secretmanager.googleapis.com`, and each OAuth credential's token URL. A Google Cloud service account key from a secret reference requires `oauth2.googleapis.com`.

**A session's request to a particular address is refused.** The proxy won't send session requests to loopback addresses on its own machine, to link-local or known cloud metadata addresses, or to other special-purpose ranges. Among these are `198.18.0.0/15` and the IPv6 ranges with an embedded IPv4 address: NAT64, 6to4, and Teredo. Private address ranges aren't refused, so hosts inside your network are callable.